**Q: For a long Claude agent run where minutes matter, I'm planning to regenerate `system` each turn with a timestamp. Good plan?**

The idea is sound but the placement is wrong. Telling Claude that time matters and showing it the elapsed time does help: in Anthropic's published runs, tasks finished sooner and cost less per task, for a small loss in score.

Never deliver the clock by rewriting `system`. Append it as a new message after the newest user message. On models that accept a mid-conversation system message, use that form for the appended note.

Since some score is given up, this is a tradeoff and not a free win. Use it when wall-clock time matters, and validate it on your eval, because the published results are directional.